**Choosing the Sonnet version to continue a Claude Opus 5 conversation**

When a conversation begun on Claude Opus 5 or Claude Opus 5.5 has to continue on a Sonnet model, the version decides what survives. Send it to Claude Sonnet 5.5 and the Opus reasoning is unreadable to the model. Send it to Claude Sonnet 5.6 and the reasoning is kept, just as it is for a conversation upgraded from Claude Sonnet 5.5. The difference lies in which thinking blocks each version can read. One exception applies: reasoning from Claude Opus 5.6 doesn't transfer to Claude Sonnet 5.6.